Having prepared a cloud bucket for a grant-writing assistant's safety records, a developer opens the Claude Console and finds no switch for zero retention on Claude's most capable models.

The feature is Enterprise Frontier Safeguards (EFS), in beta, and on Claude Platform an organization gets it for its own use in three steps.

1. Open the Programs page at `https://platform.claude.com/settings/programs`. If **Enterprise Frontier Safeguards** isn't shown, apply for it.
2. Wait for Anthropic to confirm that the organization is eligible. An Organization Admin then accepts the terms from the same Programs page.
3. Follow the EFS setup guide for the platform in use.

A developer who isn't an Organization Admin has to bring one in for the second step. Accepting the terms gives access only to organizations that don't process protected health information (PHI), and a Business Associate Agreement with Anthropic doesn't alter that.